**An API key is the only way to authenticate to the Claude API, right? That's all I've ever used.**

No, API keys are one of several choices. Claude Platform's authentication options include CLI sign-in, Workload Identity Federation, App Attest and API keys.

App Attest shows how a keyless option works. An iOS or macOS app proves through Apple's App Attest service that it is a genuine build, and Anthropic issues the device a 1-hour access token billed to your workspace. This works only for requests to `api.anthropic.com`, through the Claude for Foundation Models Swift package, which is in beta and requires the OS 27 betas. Keys still have a place there: the Simulator cannot perform App Attest, so you authenticate with an API key while developing in it.